A remark like "Only affects large payloads" or "This works in staging but not prod" describes the conditions under which a bug appears, and such a detail narrows down the cause quickly. For that reason, users are advised to include context when they describe a problem to `/debug`, the structured debugging skill in Anthropic's Engineering plugin from the knowledge-work-plugins GitHub repository.